**Q: My coding agent loves reaching for older patterns and adding packages I never asked for. If I understand right, Modern Web Guidance pushes it the other way, toward what the browser already offers. Have I got that correct?**

Yes, that is the direction it pushes. The Modern Web Guidance plugin, listed in the Claude marketplace, steers a coding agent toward native browser APIs and modern standards. The two things it steers the agent away from are the ones you describe: legacy patterns and unnecessary dependencies. It does so by placing up-to-date web platform expertise in the agent's context.